**Where is the quick entry setting on Windows?**

*A coworker with a MacBook pulls up Claude from anywhere with a keystroke. I have Claude Desktop on my Windows PC and assume it's the same app, so which setting am I missing?*

You haven't overlooked a setting. Your coworker is using quick entry, which is currently available only to Claude Desktop users on macOS. It lets Mac users start chats, capture screenshots, share application windows, and dictate messages without leaving their current task. On Windows you can still use Claude Desktop, but the quick entry features aren't part of it. Changing plans wouldn't unlock it either, since the limit is the operating system: on macOS, quick entry is open to Free, Pro, Max, Ultra, Team, and Enterprise users alike.